**Worked example: a research assistant that starts in the browser and moves to Slack**

A small team wants a research assistant. Version one will be a web chat, and version two should be reachable in Slack. The team builds on Claude Managed Agents, which is in beta.

*Step 1: pick a starting application.* Anthropic's `anthropics/claude-quickstarts` repository on GitHub has three runnable apps that pair Managed Agents with chat frameworks: `managed-agents/chat-sdk` for Vercel's Chat SDK, `managed-agents/assistant-ui` for assistant-ui, and `managed-agents/copilot-kit-ag-ui` for CopilotKit (AG-UI). The team chooses the first, which is already a research analyst in a browser chat.

*Step 2: learn how it behaves.* In that app, every conversation is backed by one persistent session, meaning a running agent instance. The session streams its reply, and the user watches tool calls in a live feed. This rests on the platform's event streaming, which gives the application real-time updates during the agent's work.

*Step 3: plan the Slack release.* The handler does not have to be rewritten for the new surface. Swapping the Chat SDK adapter moves that same handler to Slack, and Teams, Discord and WhatsApp are reachable the same way.

*Step 4: consider repeated questions.* The team notices that many requests concern one fixed collection of documents. A separate quickstart in the same repository, `managed-agents/knowledge-wiki`, addresses that case. It distills a document corpus into a knowledge wiki one time and then answers repeated questions from the wiki at a fraction of the cost. The team schedules a trial of that pattern after the Slack launch.